A genealogy site advertises that its assistant can read "700,000 words of family letters at once." The figure came from tests on a model older than Claude Opus 4.7. Now the backend is moving to Claude Opus 5.6, which has a 1M-token context window, and the developer is asked to confirm the slogan.

The slogan has to change. A tokenizer splits text into tokens, and the current one, introduced with Claude Opus 4.7, fits fewer words into the same token count. On it, 1M tokens is roughly 555k words, or about 2.5M Unicode characters. Models before Claude Opus 4.7 fit about 750k words in 1M tokens.

A 700,000-word collection falls under the older estimate and well over the current one. Both figures are approximate, so the site should advertise a number below 555k words and split larger collections across requests.